Complexity limits on schemas are looser for Claude Opus 5.6 than for Claude 5.5 and earlier models. The count of strict tools, meaning tools marked `strict: true`, can reach 256 in a request instead of 20. The limits on optional parameters and union-type parameters don't apply. The other JSON Schema limitations still hold for structured outputs and strict tool use. For example, every object must set `additionalProperties: false`.